**The two SSH clients in Claude Desktop**

The built-in SSH client is one of two clients that Claude Desktop can use to reach the host of an SSH remote session. It is part of the app, and the app also calls it the built-in library. The other client is the device's own OpenSSH client, the `ssh` program installed on the user's computer. Claude Desktop makes the connection to the session's host through one of these two clients.